Adding an AI agent to a group of people raises the importance of habits that an all-human team benefits from as well. The habits in question are defining roles clearly, writing down a north star goal, providing the right access to information, and building trust. This point about human-agent teams comes from "Building Effective Human-Agent Teams," a Claude Academy course.